**`tool_usage_log.json` in the chief of staff example**

`chief_of_staff_agent/audit/tool_usage_log.json` is a log file in the Claude Cookbook's chief of staff example, a Python project on the Claude Agent SDK. Hooks write to it; these are scripts that run automatically on events such as tool calls. If the financial-analyst subagent invokes the `hiring_impact.py` script, the invocation is logged in this file, which shows that hooks can record a subagent's activity. The hook scripts sit in `chief_of_staff_agent/.claude/hooks` and are configured in `chief_of_staff_agent/.claude/settings.local.json`. Edits and writes to the financial report go to a different log, `chief_of_staff_agent/audit/report_history.json`.